Skills in Claude Managed Agents (beta), which are filesystem-based resources of domain expertise, carry two costs. Each one takes a modest share of the session's context window, because it adds instructions and metadata that help the model use it. Mounting more of them also lengthens the time the session's sandbox needs to start. Attach to each agent only the skills its task requires.